# Review of a team runbook for the Claude Code VS Code extension

A teammate drafted an internal runbook for errors in the Claude Code VS Code extension. These are the review comments.

**Draft line:** "If the extension isn't working, reload the window."
**Comment:** Half of the first step is missing. Update the extension in VS Code's Extensions view first, then run **Developer: Reload Window** from the Command Palette (`Cmd+Shift+P` on Mac, `Ctrl+Shift+P` on Windows/Linux).

**Draft line:** "For `Failed to set model: Settings file is not valid JSON`, pick another model."
**Comment:** The problem is the broken settings file, so the runbook should say to repair it. List the other wording too, `Couldn’t set the model: Settings file is not valid JSON`, because it has the same fix.

**Draft line:** "For `The usage fix wasn’t fully sent. Open usage and try again.`, just retry."
**Comment:** When this appears after Remote Control connected, a step comes before the retry. Disconnect Remote Control, then try again.

**Draft line:** "Dictation errors and cloud session errors are unrelated."
**Comment:** Behind a proxy they belong together. `Dictation error:`, `Couldn’t load cloud sessions` and `Cloud sessions could not be loaded` all point to dictation or the Cloud tab failing behind a TLS-inspecting proxy, one that inspects encrypted traffic. Group the three messages in a single entry and keep the words "behind a proxy" in its title.